CLUE, Anthropic's detection and response platform, was demonstrated by the company's security team on a common data governance scenario: checking whether three contractors had accessed any documents they shouldn't have over the past two months. Jackie Bow, the team's technical lead, said such an investigation would typically take at least half a day of querying access logs, cross-referencing permissions and reviewing document classifications. With CLUE, Claude read the request, formulated a plan and generated the queries. It finished in minutes with a summary, recommendations and full transparency into every query run.